Three `OK` lines, for `claude-ssh.zst`, `server` and `claude`, show that the remote server and Claude Code downloaded for preinstalling on Claude Desktop's Linux SSH hosts match their manifests. The two checks differ in strength. Claude Code's manifest carries Anthropic's signature, which must be verified beforehand. The remote server's manifest has none, so a match proves only agreement with what `downloads.claude.ai` served. Save the output of the last command, because the installed files are compared with it later. The check pipes `jq` output for the builds in `HELPER_BUILD` and `CODE_BUILD` into `sha256sum -c`:

```bash
jq -r --arg b "$HELPER_BUILD" '.platforms[$b] | "\(.checksum)  claude-ssh.zst\n\(.binarySha256)  server"' helper-manifest.json | sha256sum -c
jq -r --arg b "$CODE_BUILD" '.platforms[$b] | "\(.checksum)  claude"' manifest.json | sha256sum -c
sha256sum server claude
```